A missing Claude icon in VS Code can come down to workspace trust, because the Claude Code extension doesn't function while VS Code is in Restricted Mode. The remedy applies only on the condition that you trust the folder. In that case, open the Command Palette and choose the command named **Workspaces: Manage Workspace Trust**.